**Q: I want a saved Confluence query for "things I worked on in the last month." Do I have to compute the date and paste in my account ID each time?**

You don't. CQL (Confluence Query Language) has functions for both, and the confluence plugin's API reference in Anthropic's claude-tag-plugins repository gives this example:

```
contributor = currentUser() AND lastmodified >= now("-30d")
```

Here `currentUser()` stands in for you, and `now("-30d")` is a relative date. The time functions include `now()`, relative forms like `now("-7d")`, `startOfDay()`, `startOfWeek()`, `startOfMonth()`, `startOfYear()` and `endOfDay()`. Others include `currentContent()`, `currentSpace()`, `favouriteSpaces()`, `recentlyViewedContent(limit, offset)` and `recentlyViewedSpaces(limit)`.